Back from two weeks of leave, an engineering manager faces dozens of changed tasks and wants to catch up quickly and decide what to act on first. Asana AI has two features that use Claude for this, according to Anthropic's customer story on Asana. Smart summaries helps users keep up with tasks, projects or portfolios and gives proactive insights so they stay updated on their most important initiatives. Smart chat surfaces insights and recommendations across work and tools so that teams can action work faster. The manager could use Smart summaries to see where things stand and Smart chat to get recommendations, both from within Asana's interface.